**Capturing a still image of the screen being shared**

To put a picture of the currently active share on a web page, an app needs the screenshot as a blob, an object URL made from that blob with `URL.createObjectURL`, and an `img` element whose `src` is that URL. In the Zoom Video SDK for Web, the blob is supplied by `screenshotShareView` on the media stream (`stream`). The Zoom plugin's screen-share guide in the anthropics/knowledge-work-plugins repository covers the steps.

```javascript
const blob = await stream.screenshotShareView();
const img = document.createElement('img');
img.src = URL.createObjectURL(blob);
document.body.appendChild(img);
```